# Reply to a ticket: "Automate risk acceptance for Claude from our SIEM"

**Request.** When an analyst approves an exception in our security information and event management (SIEM) system, have a job record the accepted risk in claude.ai Security posture, and extend it whenever it nears expiry.

**Answer.** The write half is not possible; the monitoring half is.

Security posture is the claude.ai page that compares our Claude settings with Anthropic's recommended security controls. An accepted risk there is an attestation, a person's recorded statement on a control. Attestations are created on that page, by someone who can attest. The Compliance API can read them and cannot create them, so neither the first acceptance nor a later one can come from a job.

Expiry is settled at save time. The attestation receives an end date 90 days after it is saved. If the person saving chooses no end date, it has none.

**What we can build instead.** With the Compliance API enabled, our tools can read the changes the page records as well as current results. The changes arrive as Activity Feed events, and because our SIEM already ingests the whole feed, we have them today. That supports three pieces of work:

1. Alert rules for risky changes on the page.
2. A mapping of the events to the Open Cybersecurity Schema Framework (OCSF).
3. A report of who accepted which risk, when, and until when, which can prompt a person to revisit an acceptance before it ends.

**Proposed flow.** The analyst approves the exception, a person who can attest records it on the Security posture page, and the SIEM picks up the resulting event.